**Q: I thought my health data access would be under Claude's app permissions like everything else on Android. How do I stop sharing my weight but keep sharing steps?**

Permissions for Health Connect, Android's central health and fitness data platform, are managed separately from Claude's other app permissions. Go to Settings > Apps > Health Connect > App permissions > Claude, where you can modify them at any time. The choice is made by data type, so you can adjust exactly what you share. You get the same control at the start: when Claude for Android requests health access, the Health Connect permissions screen lets you choose which data types to share.

Health features are in beta on Pro, Max and Ultra plans only, for US users on Android 14 or later.